**Starting everyone on the larger context window**

Engineers at a firm with a very large codebase keep forgetting to switch to the long-context version of their model, and their administrator has resorted to posting reminders in chat. The firm uses a third-party (3P) deployment of Claude Desktop.

The `prefer1m` subfield of `inferenceModels`, the key that configures the deployment's models, removes the need for reminders. Claude Desktop v1.21459.0 (2026-07-14) added it for 3P deployments. It makes a model's 1M-context variant the default selection in the model picker. The condition is that `prefer1m` be paired with `supports1m`. The administrator therefore sets both `supports1m` and `prefer1m` for that model in `inferenceModels`, and the picker then defaults to the 1M-context variant.